With only one afternoon to test a new build, a QA tester at a design studio has to decide what to check first. The studio's Mac app runs Zoom meetings in its own interface, and the developers have just moved to a newer Zoom macOS Meeting SDK.

The partner-built Zoom plugin for Claude, found in Anthropic's knowledge-work-plugins GitHub repository, has a versioning reference for that SDK that sets an order. It says: "Verify custom UI features (annotation/share/immersive) first during upgrade testing."

So the tester starts her afternoon with the three custom UI features it names: annotation, share and immersive. The remaining upgrade tests come after those. The same reference also recommends pinning the exact SDK package and re-testing controller/delegate contracts on upgrade, which she can raise with the developers.